A network administrator reads through a sample lockdown file for Claude Code. He remembers a single switch for cutting nonessential traffic, can't find it in the file, and wonders whether it was forgotten.

The omission is documented. Claude Code's HIPAA settings example, `settings-hipaa.json` in the anthropics/claude-code repository, doesn't set `CLAUDE_CODE_DISABLE_NONESSENTIAL_TRAFFIC`. The README gives the reason: that variable turns off the auto-updater, and it leaves WebFetch on.

The file handles such traffic item by item. Its `permissions` block blocks WebFetch along with other tools that send content off the computer, and its `env` block turns off error reports, `/feedback`, the feedback survey and `/install-github-app`. If the administrator adds the variable to his own copy, he should expect the auto-updater to be off.